Two outcomes can follow the certificate check when a Claude Enterprise MCP tunnel moves to a new certificate authority (CA) that you supplied with its key. When `openssl verify` prints anything but `OK`, fix whatever setup error occurred and issue the certificate again; leave every CA unrevoked and your note of the old Secret name unchanged. When it passes on a Helm install, wait out the rollout and watch for old pods to disappear, listing them by the gateway label:

```bash
kubectl -n mcp-tunnel get pods -l app.kubernetes.io/component=gateway
```